Marta runs a small online ceramics shop and wants to know how many people visit her site. While comparing analytics tools that work with Claude, she would like to know how each one says it treats visitors' data before she looks any further.

One candidate is Savri, a web analytics platform listed in the Claude marketplace on claude.com. Its tagline there reads "Privacy-friendly web analytics, ask in plain English." Savri describes itself as privacy-first and backs the label with four claims: it is GDPR-compliant by default, it uses no cookies, it stores no IP addresses, and it holds no PII (personally identifiable information). These are Savri's own statements about its platform. For Marta, the tagline also signals how the tool is meant to be used: she would ask about her traffic in ordinary language.